# Design note: two hostnames for OAuth behind an MCP tunnel

**Problem.** Our MCP server is reached through an MCP tunnel on Claude Platform (research preview). Its authorization server enforces a source-IP allowlist, which blocks Anthropic's back end from `/token`, `/register` and the discovery endpoints, so OAuth fails.

**Options.** We could allowlist Anthropic's egress ranges. Alternatively, the backend calls can travel through the tunnel while `/authorize`, which the user's browser requests, remains on our current public hostname. We chose the second.

**Resulting metadata.** With `<tunnel-domain>` as the tunnel's assigned domain, `/.well-known/oauth-authorization-server` returns these values:

| Field | Value |
| --- | --- |
| `issuer` | `https://auth.<tunnel-domain>` |
| `authorization_endpoint` | `https://<your-allowlisted-host>/authorize` |
| `token_endpoint` | `https://auth.<tunnel-domain>/token` |
| `registration_endpoint` | `https://auth.<tunnel-domain>/register` |
| `code_challenge_methods_supported` | `["S256"]` |

The MCP server has to agree with that issuer. From `/.well-known/oauth-protected-resource` it serves:

```json
{
  "resource": "https://mcp.<tunnel-domain>",
  "authorization_servers": ["https://auth.<tunnel-domain>"]
}
```

**Proxy change.** The tunnel proxy, which forwards requests to our servers, gains an `auth` entry next to the `mcp` entry:

```yaml
routes:
  mcp: http://your-mcp-server:8080
  auth: http://your-auth-server:8080
```

**Rollout risks.** Adding a second route invites writing `routes` as a YAML list. It must remain a map of names to URLs, because a list makes the proxy exit with `cannot unmarshal !!seq into map[string]string`. The edit also requires a proxy restart: `docker compose restart mcp-proxy` under Compose, or `helm upgrade` under Helm.